Travis Bryant, Head of US Mid-Market GTM (go-to-market) at Anthropic, described how he uses Claude Cowork to run a book of 4,000 accounts. He prepares customer briefs and weekly forecasts with it. He also uses it for territory scoring, in which the 4,000 accounts are scored overnight. That scoring used to take cross-functional teams hundreds of hours.